Planning three agent tool services for a tutoring marketplace, a developer assumes a newly installed server can reach any of them, or at least that one parent domain will cover all three.

Neither holds for self-hosted Claude Managed Agents. The server connects only to Model Context Protocol (MCP) hosts on its allowlist, and that list starts empty. No agent gets tools from an MCP server until the host is in `mcp.allowed_hostnames` and the change is applied. Matching uses the exact hostname, and a hostname doesn't cover its subdomains, so each service gets its own line:

```yaml
mcp:
  allowed_hostnames:
    - lessons.example.com
    - billing.example.com
    - reviews.example.com
```

If the settings file already has an `mcp` section, she edits that one instead of adding another. Saving an agent that points to an unlisted host returns a `400` error.